**Can someone show a spiffe-helper config for the Claude API? Also, where does the token end up?**

This `helper.conf` has spiffe-helper, the sidecar that fetches and refreshes SPIFFE tokens, request a JWT-SVID (signed workload identity token) for Anthropic's Workload Identity Federation (WIF):

```text
agent_address = "/run/spire/sockets/agent.sock"
# The JWT-SVID file is written under cert_dir
cert_dir      = "/var/run/secrets/anthropic.com"
daemon_mode   = true

jwt_svids = [{
    jwt_audience       = "https://api.anthropic.com"
    jwt_svid_file_name = "token"
}]
```

`agent_address` points to the SPIRE Agent socket. Despite its name, `cert_dir` is also where the JWT-SVID file goes, so with `jwt_svid_file_name = "token"` the path is `/var/run/secrets/anthropic.com/token`. Leave `jwt_audience` at `https://api.anthropic.com`, the value always requested for Anthropic. `daemon_mode = true` restates the default.